Copying identical instructions into prompt after prompt is a repetitive way to work with Claude Code. The alternative is to record those instructions once, somewhere Claude Code looks on its own whenever a request matches them, so that they take effect the same way on each occasion. The Claude Code feature that works like this is called skills.